# Where an `org:admin` token can travel when your shell uses a gateway

Some developers route Claude API traffic through a proxy or gateway by setting `ANTHROPIC_BASE_URL`. That setup needs attention before anyone uses the Admin API, which manages the organization itself, with an interactive `org:admin` OAuth token. Two settings decide which host receives the token, and both should lead to `https://api.anthropic.com`.

The first is the `ant` CLI profile. Administrative logins belong under a profile of their own, so that everyday commands don't run with elevated access. A profile that already exists retains the base URL of its first login, which is why the URL is also set explicitly.

The second is the environment variable. A proxy or gateway named in `ANTHROPIC_BASE_URL` gets the admin token unless the variable is unset first.

```bash
ant profile list   # the active profile is marked *
ant auth login --profile admin --scope "org:admin" --base-url https://api.anthropic.com
ant profile set base_url https://api.anthropic.com --profile admin
unset ANTHROPIC_BASE_URL
export ANTHROPIC_AUTH_TOKEN=$(ant auth print-credentials --profile admin --access-token)
```

Leave `ANTHROPIC_API_KEY` unset too, since the SDK and CLI use the API key when both credentials are present. The token is short-lived, and a 401 means the last line should be run again.

Leaving the session reverses these steps. Run `unset ANTHROPIC_AUTH_TOKEN`, then `ant profile activate` with the profile that carried the `*` before login. Choose a different profile if none was marked or if `admin` was. When no other profile exists, `env -u ANTHROPIC_BASE_URL ant auth logout --all` is the way out, and it deletes every profile and credential.

One side effect lingers: the shell bypasses the gateway until `ANTHROPIC_BASE_URL` is set again. Restore the earlier value, or close the shell.